**Q: I'm new to the Compliance API. Can I see what members may plug into the Claude Science desktop app?**

Yes. Call `GET /v1/compliance/organizations/{organization_id}/settings` and read these Booleans. The first five describe the standalone Claude Science desktop app:

- `claude_science_custom_connectors_enabled`: members can add custom connectors.
- `claude_science_custom_skills_enabled`: members can add custom skills.
- `claude_science_modal_enabled`: members can connect Modal cloud compute.
- `claude_science_scientific_model_endpoints_enabled`: members can use scientific model endpoints.
- `claude_science_memory_enabled`: memory is on in the app.

A sixth, `claude_science_ssh_hosts_enabled`, tells you whether members can use SSH hosts with Claude Science. These values describe the organization as a whole, so limits that come from a member's role are not reflected in them.